**Should I dedupe, sort, and fix casing before sending a Bundle's repo list?**

*My script concatenates entries from several team files, so the result is messy.*

You can skip that work. Update Bundle Repositories in the Claude Tag API (beta, for Claude Enterprise organizations only) ignores order, letter case, and repeats when a list you send replaces the stored one.

Completeness is what needs care. Any entry missing from a list you send is removed, including one that somebody added in claude.ai. Since your team files are a saved copy, read the current list first and merge in the entries to keep.

The request takes one list or both, and a list you leave out doesn't change. This body replaces only the write access list:

```json
{ "repositories": ["acme/web", "acme/api", "acme/web"] }
```